`pluginDigests` is deprecated and ignored as of Claude Code 2.1.325. The same release changed which plugins count as an organization's own. Plugins of a remote marketplace now count as the organization's when managed settings declare them, enable them and list them in `prependPlugins` or `appendPlugins`.